Lucia, a freelance developer on a client's Enterprise plan, moved her old claude.ai workspace over to the version where Claude runs threads. Afterward one reference file seemed to be missing, and the old workspace had been archived.

She had upgraded a classic project, the earlier kind without threads, to the new Projects (public beta). An upgrade leaves the member with two projects. The new one holds copies of the original's instructions, files, and memory, and its `UPGRADE-NOTES.md` file lists anything that was skipped, so that is where Lucia should look for the missing file. The original still exists in an archived state, and she can bring it back with the **Restore** button on its page.